The "Retrieval Augmented Generation" (RAG) module belongs to "Claude on Google Cloud", a Claude Academy course about Claude on Vertex AI. After introducing RAG, its lessons are Text chunking strategies, Text embeddings, The full RAG flow, Implementing the RAG flow, BM25 lexical search, A Multi-index RAG pipeline, Reranking results, and Contextual retrieval. Learners finish with the "Quiz on Retrieval Augmented Generation".